**`client.organization().federation().rules().workspaces()` (Anthropic Rust SDK)**

The `workspaces()` accessor nested under federation rules handles the workspaces attached to one federation rule. Its `list(WorkspaceListParams)` method calls `GET /v1/organizations/federation_rules/{federation_rule_id}/workspaces`, and awaiting it returns `Page<FederationRuleWorkspace>`. Its `add(WorkspaceAddParams)` method uses `POST` on that same path and returns a single `FederationRuleWorkspace`. The third method, `remove(WorkspaceRemoveParams)`, calls `DELETE /v1/organizations/federation_rules/{federation_rule_id}/workspaces/{workspace_id}` and returns `WorkspaceRemoveResponse`.

```rust
// params: WorkspaceAddParams; awaiting returns FederationRuleWorkspace
client.organization().federation().rules().workspaces().add(params).await
```